**`GetWeather` as a derived tool in the Anthropic Java SDK**

`GetWeather`, shown below, illustrates how the Anthropic Java SDK derives a Claude tool from a Java class. The class name converted to snake case supplies the tool name, and the field `location` defines a parameter. The `static` keyword is required because the class is nested; a top-level class is the other accepted form. A non-static inner class does not work, since the SDK deserializes tool inputs into instances with Jackson Databind (`com.fasterxml.jackson.databind`), which cannot instantiate one.

```java
@JsonClassDescription("Get the weather in a given location")
static class GetWeather {

    @JsonPropertyDescription("The city and state, e.g. San Francisco, CA")
    public String location;
}
```